Checks for test, example, generated or third-party directories have to be written higher in the tree: in the root `REVIEW.md`, or in the `REVIEW.md` of a parent subdirectory that does get read. The reason is that Claude Code's Code Review ignores review instruction files in or beneath directories with certain listed names. Matching is case-insensitive, applies at every depth, and needs the full name, so a directory called `Tests` is excluded and one called `integration-tests` is not.